# Design Note: Caching for a Document Q&A Service on the Claude API

**Context.** The service answers questions about one long manual using `claude-opus-5-6` and the `anthropic` Python SDK. The manual sits in the system prompt and goes out with every request. Large repeated context of this kind is what prompt caching is meant for, and the goal is lower cost.

**Decision 1: Use automatic caching.** We pass one top-level `cache_control` argument, the recommended method. It caches whichever cacheable block comes last in the request, and we annotate no blocks by hand. Our `system` value needs no restructuring and stays a string.

```python
response = client.messages.create(
    model="claude-opus-5-6",
    max_tokens=16000,
    cache_control={"type": "ephemeral"},  # auto-caches the last cacheable block
    system="You are an expert on this large document...",
    messages=[{"role": "user", "content": "Summarize the key points"}]
)
```

In production, the `system` string contains the manual's full text.

**Decision 2: Protect the prefix.** The cache matches on the request's prefix, meaning its leading content, byte for byte. An edit at any point in that prefix invalidates all the content behind it. Three rules follow for this codebase:

1. The system prompt is frozen, so nothing computed per request is written into it.
2. Any tools we add are sent in a deterministic order, the same on each call.
3. Volatile content, such as values that differ per user or per call, gets a deliberately chosen position, and reviewers check that position.